**I added `display: "updates"` to my `between_tools` request and got a 400. Don't I need it to see progress notes?**

No, remove it. On Claude Sonnet 5.5, `between_tools` is the thinking type that runs the model without up-front thinking, and it accepts exactly one field. Any `thinking` field other than `type` makes the Claude API return a 400 error, and `display` is included in that rule. Send only this:

```text
thinking: {"type": "between_tools"}
```

You lose nothing by leaving `display` out. In this mode the progress-update `thinking` blocks, which carry the model's longer notes between tool calls, arrive with their summaries already filled in, so your client can render each one that has text. The `display: "updates"` setting belongs to adaptive thinking. Note also that `between_tools` is accepted only at `high` effort or below.